**Agent skills, MCP helpers and memory tools in the Anthropic TypeScript SDK**

Agent skills gained support in the Anthropic TypeScript SDK with version 0.67.0 on 2025-10-16. Helper functions for the MCP (Model Context Protocol) SDK were added in version 0.72.0 on 2026-01-29. Version 0.79.0, dated 2026-03-16, did two further things: it added support for filesystem memory tools, and it made the thinking display setting generally available.